**Why a tag push or branch deletion fails from a Claude Code cloud session**

Pushing a tag or deleting a branch on GitHub from a Claude Code cloud session in an Anthropic-hosted environment is rejected, as is any other push of something that isn't a branch. Nothing in this check narrows the set of branches a push may update, so guarding a particular branch is a job for GitHub's branch protection rules or rulesets. The rejections come from the push restrictions of the GitHub proxy, which all of the session's GitHub operations pass through.